**Do minor bumps deserve a test run?**

*Planning our upgrade policy for the Anthropic Go SDK. We test majors carefully and take minors on trust. Reasonable for this package?*

Run your tests on minors too, because full backward compatibility isn't guaranteed there. The package generally follows SemVer (semantic versioning, where breaking changes normally wait for a major version), yet certain backward-incompatible changes may be released as minor versions. Two kinds qualify:

1. Changes to library internals that are technically public but not intended or documented for external use.
2. Changes that aren't expected to impact the vast majority of users in practice.

The maintainers take backward compatibility seriously so that upgrades go smoothly, but code that touches internals or falls outside the vast majority can still be affected by a minor release.